An organization's Claude Code features gain the ability to act on a GitHub account's repositories when an App installation on that account is linked to the organization. The account can be a GitHub organization or a user account, and the App can be either the Claude GitHub App or the Claude Approvals GitHub App. To see when such a link was made, query the Claude Compliance API endpoint `GET /v1/compliance/activities` and look for the `GitHubAppInstallationLinked` object, whose type is `github_app_installation_linked`.